**Q: I was told that Claude Managed Agents always executes tools on Anthropic's infrastructure, with no other option. Still true?**

That information is out of date. Since May 19, 2026, Claude Managed Agents has offered self-hosted sandboxes, which serve as an alternative to running tool execution in Anthropic's infrastructure.

So you have a choice about where an agent's tool execution happens: in Anthropic's infrastructure, or in a self-hosted sandbox. If you reach Claude through Claude Platform on AWS, the option applies there too, because self-hosted sandboxes became available on that platform on May 29, 2026.